**Q: In the Zoom plugin's sample Team Chat webhook handler, an event type it doesn't recognize gets an error status back, doesn't it?**

A: No. In the basic handler from the Team Chat webhook guide of the Zoom plugin, a partner-built Claude plugin in anthropics/knowledge-work-plugins, an unsupported event is logged and still answered with HTTP 200:

```javascript
default:
  console.log('Unsupported event:', event);
  return res.status(200).json({ success: true });
```

Error statuses come from the `catch` block:

```javascript
if (error.message.includes('signature')) {
  return res.status(401).json({ error: 'Invalid webhook signature' });
}
return res.status(500).json({ error: error.message });
```

An error whose message mentions 'signature' produces HTTP 401 with 'Invalid webhook signature', and any other error produces HTTP 500 with that error's message.